**Briefing: checks before generating with `sora2-i2v`**

This briefing covers three things the QuickDesign skill sets out for Sora 2 Image-to-Video, the model that QuickDesign's CLI calls `sora2-i2v`: its allowed lengths, its live lookups and its prompt shape.

*Length.* Sora 2 runs on a fixed grid of 4, 8 or 12 seconds. Nothing in between is offered, so 5, 6 and 9 seconds are all ruled out, and the skill says to plan accordingly.

*Live lookups.* Two commands pull current information from QuickDesign. The first reports what an 8-second clip costs:

```bash
quickdesign cost sora2-i2v -d 8
```

The second lists the video models and uses `jq` to keep only the entry whose slug matches:

```bash
quickdesign video models | jq '.data[] | select(.slug=="sora2-i2v")'
```

The skill points to that registry entry for Sora 2's aspect ratios and resolutions rather than listing them itself.

*Prompt.* The skill's compact skeleton has four lines, and the last one uses an aspect ratio, which the registry lookup supplies:

```
<scene description with subject + setting + lighting + mood>.
The person says: "<verbatim quoted speech>".
No music score. No subtitles or on-screen text.
<aspect ratio> format.
```

The opening line sets the scene through subject, setting, lighting and mood. The second carries the spoken words exactly as they should be said, the third tells Sora 2 to leave out music and on-screen text, and the fourth names the aspect ratio followed by `format.`